**Q: What's the point of `matter-briefing` in the litigation-legal plugin? How long a read is it supposed to be?**

Its stated purpose is to give counsel a clean read on one matter "in the time it takes to walk to a conference room." The skill, part of the litigation-legal (Litigation Counsel) plugin in Anthropic's claude-for-legal GitHub repository, frames that read around four questions: what the current posture is, what has changed, what comes next, and what is worth reconsidering. It deals with a single matter at a time, and it suits the moments before a general counsel update or a call with outside counsel.